**`direct_prompt` and `custom_instructions` in Claude Code Action v1.0**

`direct_prompt` and `custom_instructions` are v0.x inputs of Claude Code Action (`anthropics/claude-code-action`) that are deprecated in v1.0. The replacement for `direct_prompt` is `prompt`. The replacement for `custom_instructions` is the `claude_args` input carrying the `--append-system-prompt` flag. A migration looks like this:

```yaml
# Old (v0.x)
direct_prompt: "Review this PR"
custom_instructions: "Focus on security"

# New (v1.0)
prompt: "Review this PR"
claude_args: |
  --append-system-prompt "Focus on security"
```